Once the request bodies of a conversation have been captured as they went over the wire, the next question is whether any request rewrote what the previous one sent. That matters on Claude API models with preserved thinking (Claude Fable 5.1 and Sonnet 5.5+, among others), because such an edit loses the reasoning after it or fails the request. One Python command answers it for each consecutive pair, printing either `MATCH` or `MISMATCH` plus a verdict and an attribution line:

```text
python3 shared/preserved-thinking-migration/prefix_diff.py captures/conversation-0001.jsonl
```